# How to simplify a multi-turn chat backend on the Claude Messages API

These steps suit a chat service that streams replies, uses extended thinking (reasoning that Claude returns in thinking blocks) and never shows that reasoning to its users.

**1. Ask the API what the model supports.** On March 18, 2026, the Models API gained capability fields. Both of these calls began returning `max_input_tokens`, `max_tokens` and a `capabilities` object:

```
GET /v1/models
GET /v1/models/{model_id}
```

Query the model you plan to use, and read its limits from the response instead of keeping them in a hand-edited table.

**2. Leave out thinking text that you never display.** The `display` field for extended thinking launched on March 16, 2026, to let developers omit thinking content for faster streaming. The setting is:

```
thinking.display: "omitted"
```

Thinking blocks still arrived in the response. Their `thinking` field was empty, while the `signature` was preserved for multi-turn continuity. Write the parser so that it accepts an empty `thinking` value and keeps the `signature`. Expect no saving from this step, since billing was unchanged.

**3. Replace moving breakpoints with automatic caching.** A breakpoint marks the place in a prompt where caching applies. Automatic caching, launched on February 19, 2026, needed only one `cache_control` field added to the request body. The system then cached the last cacheable block and moved the cache point forward as the conversation grew, which removed manual breakpoint management. Existing block-level cache control worked alongside it, so fine-grained tuning remained possible. The launch covered the Claude API and Microsoft Foundry, so confirm which platform the service calls before removing breakpoint logic.